# Query by Query: How the S&P Global IB/M&A Tear Sheet Gathers Its Data

The tear-sheet skill in S&P Global's plugin (GitHub repository anthropics/financial-services) gives Claude a six-step data plan for investment banking and M&A company profiles. Results are written to `/tmp/tear-sheet/` immediately after each query. The six queries are a starting point, and Claude is told to split them up and follow up if results are incomplete.

**Step 1: profile and identification.** Business description, headquarters, founding year, employees, industry and ownership go to `company-profile.txt`.

**Step 2: segments and financials.** Segment revenue is pulled for 2 fiscal years so that year-over-year (YoY) growth can be computed. Financials are pulled for 4 fiscal years, but only 3 are displayed, and the earliest serves only the growth calculation. Raw financials go to `financials.csv` and segment data to `segments.csv`, which is skipped if no segment data is returned.

**Step 3: valuation and comps.** Comps are comparable companies. When the user names them, each one is queried. Otherwise the competitors tool identifies 3-5 public peers, and Claude pulls four measures per peer: EV/Revenue (NTM), EV/EBITDA (NTM), revenue growth % and EBITDA margin %. EV is enterprise value and NTM means next twelve months. The company's own multiples are saved in `valuation.csv` and peer data in `peer-comps.csv`.

**Step 4: M&A activity.** The company's acquisitions and divestitures from the last 5 years go to `ma-activity.csv`.

**Step 5: comparable transactions.** Where data permits, these deals are appended to the same `ma-activity.csv`.

**Step 6: relationships and ownership.** Customers, suppliers, partners, and institutional and insider ownership are written to `relationships.txt`.